**New to Claude Haiku 5.5. What is it for, and which effort level should I pick?**

Claude Haiku 5.5 targets work that is high in volume and sensitive to latency, with classification, extraction and routing as typical jobs. Its effort parameter, which governs how much the model thinks, accepts all five levels: `low`, `medium`, `high`, `xhigh` and `max`.

Begin at `medium`. It is the default and the recommended starting point for most work, agentic coding included. Move to `high` when you have knowledge work, longer agent tasks, or instructions that must be followed strictly.

Keep `xhigh` and `max` for cases where your evals demonstrate better quality. If you end up at those levels, run Claude Sonnet 5.6 alongside it and compare performance, cost and speed.